**The Admin API in the ant CLI and SDKs**

The Admin API is the interface for managing an organization with Anthropic. On Aug 26, 2026, Anthropic announced that it was available in the ant CLI and in seven SDKs: Python, TypeScript, C#, Go, Java, PHP, and Ruby. The changelog entry, titled "Manage your organization from the ant CLI or any SDK", labeled the release a beta and gave the account type as API.